**Q: I see both `Tool...` and `BetaTool...` classes in the Claude C# SDK. Which family do I use to define tools and send results back?**

That depends on the endpoint you call. For `client.Messages.*`, the Anthropic C# SDK keeps its non-beta tool-use types in `Anthropic.Models.Messages`: the `Tool*` classes for tool definitions, plus `ToolUseBlock` and `ToolResultBlockParam`. For `client.Beta.Messages.*`, the tool types are named `BetaTool*` and are in `Anthropic.Models.Beta.Messages`.

```csharp
// Tool*, ToolUseBlock, ToolResultBlockParam
using Anthropic.Models.Messages;

// BetaTool*
using Anthropic.Models.Beta.Messages;
```

A tool-using app that sends its requests through `client.Messages.*` works with the first family. The `BetaTool*` family applies once a request goes through the beta path.